What Claude remembers in an organization is removed on different terms depending on where it lives. A project's memory goes away when the project itself is deleted, and that includes deletion under a retention period covering projects. The rest of a current member's memory follows the time limit set for chats, provided the new unified Claude experience is on. That limit is the organization's custom data retention period.